A developer building a staff directory for a university asks Zoom for its users and gets back only a hundred. He wants to know how to request the next batch. According to the Zoom plugin's GraphQL reference, the beta Zoom GraphQL API uses cursor-based pagination, where a cursor is a marker for a position in the list.

A paged query passes `first` for the batch size and `after` for the cursor to continue from. The response has `edges`, each carrying a `node` (the record) and a `cursor`, plus `pageInfo`, which reports `hasNextPage` and `endCursor`:

```graphql
query PaginatedUsers($cursor: String) {
  users(first: 100, after: $cursor) {
    edges {
      node {
        id
        email
      }
      cursor
    }
    pageInfo {
      hasNextPage
      endCursor
    }
  }
}
```

While `hasNextPage` is true, he passes `endCursor` as `$cursor` in the following request.